**Q: In the NVIDIA OpenShell demo for Claude Managed Agents, the worker inside the sandbox has to talk to Anthropic somehow. How much of the API does it get?**

Six routes. In the OpenShell quickstart in anthropics/claude-quickstarts, the worker is `ant beta:worker run`, which runs inside a session's sandbox on your machine. It reaches Anthropic through six routes on `api.anthropic.com`: four are on its own session, and two are on work items in its own environment. The environment here is the self-hosted environment, a work queue from which your machines claim sessions. In this demo a sandbox can reach no other host. OpenShell denies network access that `policy.yaml` does not allow, and it logs its network decisions.